`ANTHROPIC_CUSTOM_HEADERS` is one of three header sources to inspect when upgrading the `anthropic` Python SDK from 0.x to 1.x; `default_headers` and `extra_headers` are the other two. Each header map is checked for the same header name in more than one casing and for values of type `bytes`. This map has both:

```python
extra_headers={"X-Team": "search", "x-team": b"search"}
```